A demand generation manager opens the files of a plugin her team has just installed and keeps finding odd labels that begin with two tildes where she expected product names. She wonders whether the setup is unfinished.

Nothing is missing. In the marketing plugin from Anthropic's GitHub repository anthropics/knowledge-work-plugins, plugin files use `~~category` as a placeholder for whatever tool the user connects in that category. The words after the tildes name a kind of tool, and the tool she connects fills the slot. For example, `~~marketing automation` might mean HubSpot, Marketo, or any other marketing platform with an MCP server, the connector through which a tool is attached. If her company runs its campaigns in Marketo and she connects it, every `~~marketing automation` reference stands for Marketo. For a team that connected HubSpot, the same text stands for HubSpot.